# Worked Example: Reading the Response to an Archived Dream

A developer archives a finished dream through the Claude API's `POST /v1/dreams/{dream_id}/archive` and receives a 200 response. The body is a `BetaDream` object, the record of an asynchronous job that took a memory store and past sessions as reading material and wrote a reorganized version of that store. Here is an excerpt with placeholder values:

```json
{
  "inputs": [
    { "memory_store_id": "x", "type": "memory_store" }
  ],
  "output_behavior": { "type": "create_new" },
  "outputs": [
    { "memory_store_id": "memory_store_id", "type": "memory_store" }
  ],
  "usage": {
    "cache_creation_input_tokens": 0,
    "cache_read_input_tokens": 0,
    "input_tokens": 0,
    "output_tokens": 0
  }
}
```

**Which stores were involved?** Both `inputs` and `outputs` are arrays. The entries shown pair a `memory_store_id` with the type `"memory_store"`.

**Was the original store changed?** The `output_behavior` object answers this, and here it is `{"type": "create_new"}`. A dream's default is to put its result in a new memory store and leave the input store untouched. A dream run with `update_existing` writes into its input memory store instead.

**How many tokens were used?** The `usage` object reports four counts: input tokens, output tokens, cache creation input tokens and cache read input tokens.

Beyond the excerpt, the example response includes `id`, `type` set to `"dream"`, `status`, `session_id` and `instructions`. Timing appears in `created_at`, `ended_at` and `archived_at`. The `model` object has `id` and `speed`, and the `error` object has `message` and `type`.

These shapes belong to a research preview and may change without a deprecation period.